**Forty lookups into a literature search**

Graduate students use a research assistant built on Claude Sonnet 5.6 to follow citations from paper to paper. On long searches it fetches one paper after another with little commentary, and students reload the page because they assume that it froze.

The short notes written between tool calls are progress updates (beta), which Claude Sonnet 5.6 returns as `thinking` blocks. The model writes fewer of them in long chains of tool calls, so many consecutive fetches can pass in silence. Higher effort also reduces them.

The developer has two remedies: request updates in the system prompt, or count silent steps and send a turn-scoped system message asking for one. The text is readable with `display: "updates"` and the `thinking-display-updates-2026-08-18` beta. On Claude Sonnet 5.6, only notes longer than a sentence or two become updates, and shorter remarks stay `text` blocks.